Agent Composer is a feature of Pelanor's Claude-powered FinOps platform that Anthropic's case study said would launch in August. It lets customers define custom cloud cost monitoring goals in plain English and has Claude create the complete automation. The case study gives two example requests: "alert me if any customer's costs exceed 30% of revenue" and "watch for new service adoption across engineering teams."